An IT administrator has been asked by colleagues how they could work with Filevine without leaving a Claude conversation. Before he agrees to anything, he wants to know what piece of software sits between the two systems.

That piece is an MCP server, the component through which Claude reaches an outside service. The Filevine API Connector, listed in the Claude marketplace as Filevine, gives Claude access to the Filevine API by way of such a server. Because Claude can reach the API through it, users can interact with Filevine directly from Claude.

He can therefore describe the path to his colleagues in three parts: the user works in Claude, Claude goes through the connector's MCP server, and the server provides access to the Filevine API.